**Two requests for a Google identity token, compared line by line**

A workload that federates from Google Cloud to the Claude API first needs a Google-signed identity token, which it later exchanges for a short-lived Claude API access token. The token can be requested over HTTP from the instance metadata server or through the gcloud CLI.

The HTTP form, sent from inside the workload:

```text
GET http://metadata.google.internal/computeMetadata/v1/instance/service-accounts/default/identity?audience=https://api.anthropic.com&format=full
Metadata-Flavor: Google
```

The gcloud form:

```bash
gcloud auth print-identity-token \
  --audiences="https://api.anthropic.com" \
  --include-email
```

| Purpose | Metadata server | gcloud CLI |
|---|---|---|
| Set the audience | `audience=https://api.anthropic.com` | `--audiences="https://api.anthropic.com"` |
| Get the `email` claim | `format=full` | `--include-email` |
| Request header | `Metadata-Flavor: Google` | not part of the command |

The audience is whichever value the team registers on the Anthropic side, and the request has to ask for that same value. In the HTTP request, `format=full` is what makes the response carry `email`, so it stays in the query string.

Decoding the result gives a payload of this shape:

```json
{
  "iss": "https://accounts.google.com",
  "aud": "https://api.anthropic.com",
  "sub": "104892...",
  "azp": "104892...",
  "email": "inference-worker@my-project.iam.gserviceaccount.com",
  "email_verified": true,
  "exp": 1775527120
}
```

Here `aud` reflects the requested audience, `iss` names Google as the issuer, and `email` is the address of the Google service account.